# Which creator identity should I read: plain variable or signed token?

Claude Code self-hosted environments (public beta on Team and Enterprise plans) expose a session's creator in three places. Two of them are plain environment variables on surfaces that never verify the session token.

**Choosing something on the orchestrator, such as a machine image?** Read the plain variables in the `spawn-runner` hook, for example `CLAUDE_RUNNER_ACCOUNT_EMAIL` and `CLAUDE_RUNNER_ACCOUNT_ID`. The hook runs on the orchestrator for a queued session at a point when no runner exists yet. The values come from the work order, a signed single-use token that authorizes spawning one runner. The orchestrator doesn't check the work order's signature. It trusts the claims because the work order arrives over its connection to Anthropic, and the environment secret authenticates that connection.

**Labelling work inside the session, such as a commit trailer?** A wrapper script, which runs in the session before Claude starts, can read `CCR_SESSION_ACCOUNT_EMAIL`. This is the creator's email, pulled out of the token in advance with no signature check. Keep it away from auth decisions.

**Letting a downstream service decide access?** Send `CLAUDE_CODE_SESSION_ACCESS_TOKEN`, the JWT that Anthropic signs. It gives the service independent cryptographic proof, so the service doesn't have to trust the runner's environment.

| Need | Read | Where |
| :- | :- | :- |
| Machine image selection | `CLAUDE_RUNNER_ACCOUNT_ID`, `CLAUDE_RUNNER_ACCOUNT_EMAIL` | `spawn-runner` hook |
| Commit trailer or other label | `CCR_SESSION_ACCOUNT_EMAIL` | Wrapper script |
| Proof for another service | `CLAUDE_CODE_SESSION_ACCESS_TOKEN` | Inside the session |